Spend limits and usage-tier rate limits are organization-level controls that stay in force when an organization uses Claude Managed Agents (beta). They apply in addition to the limits on the Managed Agents endpoints themselves, which are 300 requests per minute for create operations and 1,200 requests per minute for read operations. The endpoint figures do not replace these organization-level limits.